Three missed keep-alive requests in Zoom RTMS correspond to stop reason 24, `STOP_BC_KEEP_ALIVE_TIMEOUT`. Other timeouts are 11 (`STOP_BC_CONNECTION_TIMEOUT`) and 19 (`STOP_BC_AWAIT_RECONNECTION_TIMEOUT`). Interrupted instance, signal and data connections take 12, 13 and 14 in that order, while abnormal closes of the signal and data connections take 15 and 16. An internal error is 10 (`STOP_BC_INTERNAL_EXCEPTION`), an exit signal is 17 (`STOP_BC_EXIT_SIGNAL`) and failed authentication is 18 (`STOP_BC_AUTHENTICATION_FAILURE`). The Zoom plugin's `rtms` skill in anthropics/knowledge-work-plugins lists all of them under `RTMS_STOP_REASON`.